**Minimal JSON for registering SPIRE as a federation issuer with Anthropic?**

For a SPIRE OIDC Discovery Provider that is publicly reachable, Anthropic's example issuer has three fields:

```json
{
  "name": "spire-prod",
  "issuer_url": "https://oidc-discovery.prod.example.com",
  "jwks": { "type": "discovery" }
}
```

`name` is the issuer's name, `issuer_url` holds the discovery provider's public URL, and `jwks` selects `discovery` mode. No keys appear in the body, because Anthropic retrieves them. It requests `/.well-known/openid-configuration` from that URL, reads the `jwks_uri` in the response, and follows it to the trust domain's signing keys. Workload Identity Federation for the Claude API then uses those keys to validate JWT-SVIDs, the signed JWTs that SPIRE issues to workloads.